**Q: I've ended up as the person on my team who actually likes Claude Code. Is there anything from Anthropic meant for someone trying to get the rest of the team on board?**

Yes, the Claude Code champion kit, a guide in the Claude Help Center written for an engineer in your position. It explains the behaviors of a champion (the teammate who uses the tool well, talks about it openly and makes it easy for others to follow). It also includes a thirty-day playbook, guidance for responding to common concerns, and a quick-reference sheet you can hand to any colleague.

You are not expected to work through it from top to bottom. It collects patterns that have worked across many engineering organizations, so take the ones that suit your team and skip the others.